Enterprise Frontier Safeguards (EFS) can't be avoided through model selection inside a Claude Platform workspace where it has taken effect. Picking a model that doesn't require data retention leaves the request under EFS, because the beta offering applies to every request to every model in that workspace. An organization that wants some requests on EFS and others off it should put them in separate workspaces, then send each request with the Developer API key or workspace ID of the intended workspace.